**I'm the admin for our company's Claude account. How does setup go for Salesforce in Claude, and does everyone in the company end up with it?**

As an admin you have two jobs. You connect Salesforce once for the organization, and you choose which groups get the plugin. Who receives Salesforce in Claude therefore depends on the groups you select. An admin could, for instance, pick the groups that contain sellers, since the plugin brings a seller's accounts, opportunities, and pipeline into Claude. Anthropic described this setup when it announced the beta on September 15, 2026. The beta is on all paid Claude plans, for organizations that Salesforce approves through its beta sign-up.